# Filtering Claude Code hooks by arguments: the `if` field

Hooks in Claude Code are user-defined handlers that run at set points in its lifecycle. A `matcher` narrows a tool-event hook by tool name. The `if` field, placed on an individual handler, is more precise: written in permission rule syntax, it tests the tool name and the call's arguments together.

An `if` value is a tool name followed by a pattern in parentheses, such as `Bash(git *)`. What the pattern is compared with depends on the tool:

| Tool | The pattern matches |
| :- | :- |
| `Bash`, `PowerShell`, `Monitor` | the command |
| `Read`, `Edit`, `Write`, `NotebookEdit` | the file path |
| `Grep`, `Glob` | the call's `pattern` argument |

Any tool outside this table takes its full name alone, with no parentheses, and the hook script inspects the input itself.

Covering several tool names takes one of two approaches. You can write separate handlers, each with its own `if`, so that `"Edit(*.ts)"` and `"Write(*.ts)"` together catch TypeScript changes from both tools. Alternatively, you can match at the `matcher` level, where pipe alternation such as `Edit|Write` is supported.

Six events honor the field: `PreToolUse`, `PostToolUse`, `PostToolUseFailure`, `PermissionRequest`, `PermissionDenied` and `PreSkillShellCommand`. On every other event, adding `if` means that the hook does not run.

The filter is best-effort. When Claude Code cannot split a Bash input into subcommands, it skips the pattern and runs the hook. An allow or a deny that must be enforced belongs in the permission system rather than in a hook.